A school district's bus-routing tool needs a clear rule for its listener: each time the agent's session pauses, should the loop leave or stay?

In Claude Managed Agents (beta), the answer depends on the stop reason of `session.status_idle` and on whether a workflow run (a background execution of a multi-agent program the agent wrote) remains open.

- `requires_action`: keep reading.
- `end_turn` with any run still open: keep reading.
- `end_turn` with no run open: stop, unless your own request, such as an interrupt, caused the idle.
- Other reasons, such as `budget_reached`, `retries_exhausted` or `refusal`: write your own handling.

Leave the loop on `session.status_terminated` as well.

Take care with `retries_exhausted`. When an ended run's result is still unread, the server starts a new turn by itself, and a loop that exits on that idle misses the turn.